**I assumed zero data retention applies to Claude Managed Agents and that transcripts vanish when a session finishes. Is that right?**

No on both counts. Claude Managed Agents, which is in beta, is not eligible for zero data retention (ZDR). There is one exception: self-hosted Managed Agents under Legacy ZDR. Both parts of that condition matter, since the exception covers the self-hosted form and only under Legacy ZDR.

As for transcripts, a Managed Agents session is a stateful resource. Its transcript stays stored until you delete it, so an agent finishing its task does not clear the conversation. To remove a transcript, you have to perform the deletion yourself.